**Same status code, smaller set of triggers**

A 400 response does not always mean that a Claude API integration has reached the API version where a parameter was removed. Before version `2026-10-21`, the error depends on what value is sent and which model receives it. A non-default setting aimed at Claude Mythos Preview, or at any model from Claude 4.7 onward, is refused. The request parameters governed by this rule are `temperature`, `top_p` and `top_k`, which version `2026-10-21` went on to remove outright.